**The valuation-reviewer component**

`valuation-reviewer` is a component of the Valuation Reviewer plugin in the Claude marketplace on claude.com. It ingests a fund's GP valuation packages, meaning those from the general partner that manages the fund. It then runs them through the valuation template and stages reporting for the LPs, the limited partners invested in the fund. Its description sets a boundary on its use: it is meant for quarter-end portfolio valuation review and is "not for deal-time underwriting."